**Question from a developer behind a corporate proxy:** Could a Claude Tag `bearer` credential carry `Proxy-Authorization`? I thought it could inject whatever header I name.

**Answer:** Not that one. A `bearer` credential adds headers to Claude's request, but any name beginning with `Proxy-` is disallowed, and `Proxy-Authorization` falls under that prefix. Eight specific names are also blocked:

- `Connection`
- `Content-Length`
- `Host`
- `Keep-Alive`
- `TE`
- `Trailer`
- `Transfer-Encoding`
- `Upgrade`

Changing the capitalization won't get around the list, because the API ignores case in header names. And a request with a refused field stores nothing, so the credential's other headers aren't saved either. This concerns Bundle credentials in the Claude Tag API, a beta that only Claude Enterprise organizations can use.